**Q: `dontAsk` in Claude Code means "stop asking and just do everything", right?**

No, it works nearly the opposite way. The `dontAsk` permission mode auto-denies every call that would otherwise show you a permission prompt. One exception exists: in some setups, a mod you installed can still approve some of those calls.

Several things keep running in `dontAsk` mode:

- file reads in your working directories
- other actions that need no approval
- tools you pre-approved through `/permissions` or `permissions.allow` rules

An allow rule doesn't rescue everything, though. `AskUserQuestion` and some other calls are denied in `dontAsk` mode even if you have allowed them. The mode that skips most prompts and lets actions proceed is `bypassPermissions`, which is meant only for isolated environments like containers or VMs.